**`--permission-mode dontAsk`**

`--permission-mode dontAsk` makes Claude Code deny any call that would normally trigger a permission prompt. In a CI/CD job, a deployment tool missing from the allowlist is simply refused, and the job never pauses for a reply. There is one exception: a call that a PreToolUse hook (a hook that runs before a tool call) approves still goes ahead.

```bash
claude -p "..." --allowedTools "mcp__deploy-staging__status" --permission-mode dontAsk
```